Text spilling past or cut off at a box or slide boundary is the first thing to look for in rendered slide images, since no defect is more common and users always see it. The exception is a font the preview renders unreliably, where the ~10% extra room given to its container counts for more than how it appears to fit. Long exposure to the generating code biases the eye, so every image needs a fresh look, possibly from a subagent. Anthropic's `pptx` skill in anthropics/skills calls this step visual QA.